**Two HTTP methods instead of the full Claude Tag API**

Being a Claude Enterprise organization grants access to the beta Claude Tag API, which manages Claude's Slack channel and workspace settings, but it doesn't always grant every kind of request. Certain organizations are limited to sending `GET` requests and `DELETE` requests and nothing else. The condition that triggers this limit is a restricted compliance configuration on the organization, with zero data retention as an example.